Graduate student Amelie noticed that her Claude Pro usage ran down sooner than usual on a day when she asked for several long, cited investigations for her thesis on coastal erosion. She sent no more messages than on other days, and she wonders whether those investigations are counted under separate rules.

They are not. She was using Research, the feature on Pro, Max, Team and Enterprise plans in which Claude runs multiple searches and compiles a thorough answer. Research falls under the same usage limits as standard Claude conversations. A research session can consume those limits faster, however, because Claude retrieves multiple sources and writes comprehensive responses.

Amelie can keep Research for questions that need that depth. For quick exchanges, she turns it off by clicking the blue indicator at the bottom of the chat window.